**What is the Neon plugin for Claude, and what does it actually let me do?**

The Neon plugin is listed in the Claude plugin marketplace, and it lets you manage your Neon backend. Its listing names two components that do this work: the Neon agent skills and the Neon MCP Server, where MCP stands for Model Context Protocol. The tagline opens with "Manage your Neon backend with the Neon agent skills and the Neon MCP Server". If you run a backend on Neon and want to handle it from Claude, the plugin gives you both the skills and the server under a single marketplace entry.